**`updated_at.gte` is anchored to the last completed run**

`updated_at.gte` in a Claude Compliance API remote session poll (`order_by=updated_at`, Claude Enterprise) belongs about 2 hours before the start of the last completed run. A run is complete when it reached a `null` `next_page` and its transcripts were fetched. The initial default-order listing counts as one. Record each start time. The newest `updated_at` received is unsafe: it can trail activity, by 1 hour or more in a long turn, and one session's time can be stored after another session's later time.